**Q: Once inherited numbers are mixed into a Claude workspace's rate limit response, how do I tell them apart from the ones we set ourselves? And what turns them on?**

Pass `include_inherited=true` to the workspace endpoint of the Rate Limits API. The response then also lists the limit values that the workspace inherits from its organization. Leave the parameter off and those values are simply absent; you get overrides only.

Every limit value on the workspace endpoint has a `source` field that says where it comes from. An inherited value is marked:

```json
{"type": "organization"}
```

An override stored on the workspace is marked `{"type": "workspace"}`. Branch on `source.type` to separate the two kinds. The call needs Admin API credentials, like the rest of the Rate Limits API.